**My dev server only speaks HTTPS on 8443, and the Claude Desktop preview keeps opening plain HTTP. Can I change the address?**

Yes, with the `url` field. The preview in the Claude Desktop Code tab opens `http://localhost:<port>` unless told otherwise. Adding `url` to the server's entry in `.claude/launch.json` replaces that address:

```json
{
  "version": "0.0.1",
  "configurations": [
    {
      "name": "my-app",
      "runtimeExecutable": "npm",
      "runtimeArgs": ["run", "dev"],
      "port": 8443,
      "url": "https://localhost:8443"
    }
  ]
}
```

Local HTTPS is one common reason to set it. Two others are apps served from `*.localhost` subdomains and apps that sign you in through a redirect. For a localhost address, give only the origin, without a path or query, and keep its port equal to the entry's `port`, as both are 8443 here.